Working from memory of a hallway chat, an administrator at a bakery wholesaler was ready to invent friendly labels for the permissions on the delivery route tools.

Labels of his own won't do. When Keycloak serves as the authorization server for a self-hosted Claude Managed Agents deployment, each scope of the MCP server (the server that offers those tools) gets a Keycloak client scope, and that client scope must have the scope's name. On its **Settings** tab, **Include in token scope** must be turned on.

That is why the MCP server's scope names and exact URL are among the things to have before beginning. The names become the client scope names, and the URL goes into **Included Custom Audience** on each client scope's **Audience** mapper. He collects both in writing before opening Keycloak.